Opus and fable are two of the extraction models measured in the README of the Claude for Healthcare contracts skill. Opus scored 100% on paraphrase recall and 91% on chain resolution in family mode, where an amendment family is grouped into one extraction call. It finished the 500-document sweep in 389 seconds, with 0.2% of documents needing rescue. Fable scored 98% and 93%, took 463 seconds and also left 0.2% for rescue. The timings came from one 18-core laptop at concurrency 32, and the README says the relative shape is the signal, not the absolute seconds.